A wedding-planning startup has a TypeScript chat widget, a PHP vendor portal and a Ruby email worker. An engineer copied the option name for the backup-model state from the widget into the Ruby worker, and a reviewer flagged the spelling.

The reviewer is right. All three SDKs let a request option carry the state of the client-side refusal fallback middleware (beta), which retries requests that Claude declines, but the names differ. TypeScript and PHP both build the state with `new BetaFallbackState()` and pass it in the `fallbackState` request option. PHP offers a second route as well, the constructor's `state`. Ruby uses a namespaced class and a snake_case key:

```ruby
state = Anthropic::BetaFallbackState.new
# on the beta Create a Message call:
#   request_options: {fallback_state: state}
```

The email worker therefore needs `fallback_state` inside `request_options`, while the widget and the portal keep `fallbackState`.